`thinking={"type": "adaptive"}` is the argument that makes an Anthropic Python SDK call use adaptive thinking, where Claude determines whether and how long to reason. This call goes to Claude Opus 5.6 with `max_tokens` at 16000, then prints only the blocks whose `type` is `"text"`.

```python
client = anthropic.Anthropic()

prompt = "Why might adding one month to January 31 break a scheduled job?"

response = client.messages.create(
    model="claude-opus-5-6",
    max_tokens=16000,
    thinking={"type": "adaptive"},
    messages=[{"role": "user", "content": prompt}],
)

for block in response.content:
    if block.type == "text":
        print(block.text)
```